A facilitator who already has a machine running Docker can host the Minecraft workshop's leaderboard and bot relay there. It takes values for the two keys, `WORKSHOP_KEY` (for participants' bots) and `ADMIN_KEY` (for the facilitator), and the command `docker compose up -d`. Something must terminate HTTPS in front of it, with Caddy, an ALB and a cloudflared named tunnel given as examples, and `PUBLIC_URL` needs to be set. This route is hosting option C for the Agent Battle event server in anthropics/cwc-workshops.